**Taking a live plugin out of Anthropic's directory**

Once a plugin is published and live in Anthropic's directory, removing it means asking the directory to stop listing it. The change may not show everywhere at once, since it can take time to reach every Claude app. A developer makes the request from the plugin's page in the developer portal at claude.ai/directory/manage, where the menu in the page header holds **Delist plugin**. Existing installs stop receiving updates after delisting and may be removed.